A hotel chain's concierge backend has a "fast mode" flag that tells the model to skip reasoning. On Claude Opus 5.5 the flag breaks every request, and lowering other settings does not help.

The flag sends `thinking: {"type": "disabled"}`, which Claude Opus 5.5 answers with a 400 error at every effort level. Adaptive thinking always runs on this model and cannot be turned off. The primary control over how much it reasons and what a request costs is effort, so fast mode should drop the `thinking` field and pick a lower level:

```python
response = client.messages.create(
    model="claude-opus-5-5",
    max_tokens=4096,
    messages=[{"role": "user", "content": "Suggest a rainy-day activity near the hotel."}],
    output_config={"effort": "low"},
)
```

Features running at `xhigh` or `max` need a large `max_tokens`, because that hard limit counts thinking and response text together.